An HR manager received a skill from an outside consultant, uploaded it to Claude Desktop, and saw it come back with **Pass**. She drafted a note telling her department that the skill was certified safe.

The note overstates the result. In Claude Desktop on third-party (3P), skill scanning has a model review a skill or plugin, and a pass means that the scan found no sign that it is malicious. It isn't a guarantee of safety. A program can read a file differently from the model that scanned it. Some content also goes unexamined, such as what is inside Office files and compiled programs, which the scan can't open, and files in a skill that are skipped by name, such as PNG images and PDFs. An accurate note would say that the scan found no sign of malicious content in the consultant's skill.